**First session on self-hosted Claude Managed Agents: I sent a message, the agent made a tool call, and nothing has happened since. Where do I look?**

Check whether a worker is polling the environment that you selected for the session. A blank agent's built-in tools, `bash` among them, run on a worker. When the environment has none, the first tool call simply waits until a worker runs it.

An administrator can confirm this by opening the environment in the console and looking at its **Workers** tab, which shows that environment's workers. Administrators are also the people who create environments. For later sessions, pick an environment that a worker is polling.